Agent, Session, Environment and Container are the names of the four core concepts in Claude Managed Agents. Three of them map to API endpoints: agents are found at `/v1/agents`, sessions at `/v1/sessions`, and environments at `/v1/environments`. The Container is the one concept without an endpoint. An agent holds capabilities and persona, a session is a stateful interaction with that agent, an environment is the template used to provision containers, and a container is the isolated compute instance in which the agent's tools execute.